# Glossary: altitude, depth and range

These three terms come from lesson 32 of AI Fluency for Scientists (beta), a Claude Academy course. The 2-minute lesson is called "Think more ambitiously: level up your ideas". It argues that AI is useful for making an idea more ambitious and not only for carrying it out faster. Each term names a different kind of ambitious version to request from Claude.

**Altitude.** A version that aims at the larger outcome. It identifies what the work is really for and describes going after that outcome directly. The lesson's prompt words it this way: "what outcome is this really for, and what would going after that outcome directly look like?"

**Depth.** A version that does the work more thoroughly. The standard is the best person in the world doing the job. In the prompt: "what would the most thorough version look like, done as the best person in the world would do it?"

**Range.** A version that borrows methods from other fields. In the prompt: "which other fields' methods would change what's possible here?"

**Using the terms together.** The learner enters one prompt in the course chat. It opens with these two requests, and the three questions above follow as a list:

```
Pick one of my experiments from my folder and walk me through how I can think more ambitiously here.

Give me three versions, each ambitious in a different way:
```

The learner does not choose the experiment, since the prompt asks Claude to pick one from the folder. The three versions stand as alternatives to a fourth option, which is doing the same project sooner.